"Prompt-grader agreement" is the first grader design check in the audit checklist of Anthropic's eval-audit-and-sweep skill. A grader is the function that turns a model output into a score. Claude is told to read a few prompt/grader pairs side by side and confirm that the grader rewards what the prompt asks for. The checklist gives two common drifts: the prompt says "reach at least threshold X" but the grader passes only on strictly exceeding X, or the prompt asks for an explanation but the grader checks only the final number. Such drift penalises models that follow the instructions.